**Q: Is there a way for our loan officers to work their nCino Mortgage pipeline from inside Claude?**

Yes. nCino Mortgage LO MCP is a plugin listed in the Claude marketplace, and it lets loan officers manage their nCino Mortgage pipeline directly from Claude. Its listing, at claude.com/marketplace/plugins/ncino-mortgage-lo-mcp, carries the tagline "Manage nCino Mortgage pipeline with Claude" and an "Add to Claude" link. The plugin is built on the open Model Context Protocol and provides 22 tools, each with a name that begins with `ncino_mortgage_`. Those tools cover loans, loan applications, borrowers, partners and AUS. Loan officers use the plugin through conversation with Claude instead of clicking through the pipeline.